GitHub Actions is the identity provider shown in the example response of Get Federation Issuer, a beta organization endpoint of the Claude API. It appears as a federation issuer, meaning a registered external OIDC identity provider that the organization trusts for the RFC 7523 jwt-bearer grant. Two fields identify it:

```json
"issuer_url": "https://token.actions.githubusercontent.com",
"name": "github-actions"
```

The `issuer_url` must match the JWT `iss` claim exactly.